**Four safeguards for letting Claude run code in a webpage**

Cookies, storage and same-origin requests are all within reach of code that runs in a page's context with the page's privileges. Before allowing that in Claude's browser use tool (`browser_toolset_20260801`), make sure the session carries no credentials, leave the domain allowlist active, record the code Claude emits, and handle the returned value as untrusted. That value is the last expression rendered as text, since Claude supplies an expression rather than a `return` statement. The member providing this is `javascript_exec`, which is disabled unless you set `"configs": {"javascript_exec": {"enabled": true}}`.